An engineering manager at an online retailer counts on Claude stopping to confirm before it merges code or deletes anything in GitHub. She is about to approve a desktop app update for her whole department.

She should check one behavior first. In Claude Desktop 19.39161.1 or later on third-party inference, a task in Auto mode can call the write tools of the local GitHub connector, the server built into the app, without a prompt. That includes irreversible tools such as `merge_pull_request` and `delete_repository`. To keep the prompt, her admin must follow Anthropic's "Write tools in Auto mode" guidance before devices update. If the department needs no write access at all, setting `readOnly` to `true` in the connector's `managedMcpServers` entry removes every write tool, so Claude never sees them.